The gallery assistant for a wedding-photography studio cannot sign in to its photo-storage tools. The server is declared on the agent and a credential sits in the vault, yet every call fails to authenticate. The developer notices that one address ends in a slash and the other doesn't, and starts editing that.

In Claude Managed Agents (beta), the slash is not the culprit. The thing to confirm is that the vault credential's `mcp_server_url` refers to the same MCP server as the agent's `mcp_servers[].url`. The two URLs are normalized before they are matched, so host casing, a default port and a trailing slash make no difference.

Put the two values side by side and compare the parts that count: the path, the subdomain and any non-default port. If one says `photos.example.com/mcp` and the other `files.example.com/mcp`, correct whichever is wrong.